**Q: Separate system prompts for Claude Sonnet 5.5 and Claude Opus 5.5, `prefix_mismatch_behavior` set to `"error"`. Where should I expect the 400?**

As observed on the Claude API on 2026-12-16, moving from Claude Sonnet 5.5 to Claude Opus 5.5 returns a 400 on the switch itself. Going from Opus 5.5 to Sonnet 5.5 and back returns the 400 on the return to Opus 5.5. In both routes the failing item is Sonnet 5.5's `thinking` block, because Opus 5.5 reads it and checks that the content before it is unchanged, while the per-model prompt differs. A per-model tool set has the same effect. With `"drop_block"`, only the other model's blocks are dropped. Giving both models the same `system` and `tools` removes the break.